A report-writing service handles cut-off drafts by resending the partial text as the final assistant message so that the model finishes it. It also slips a note such as "the client's fiscal year starts in April" into that position. Both habits are prefills, and moving from Claude Sonnet 4 to Claude Sonnet 5.6 turns them into 400 errors, because the conversation has to end with a user message.

Both pieces of text move to the user's side. A continuation becomes a user message that quotes the interrupted text:

```text
Your previous response was interrupted and ended with `[previous_response]`. Continue from where you left off.
```

The service substitutes the partial draft for the placeholder. Context reminders such as the fiscal year note go in the user turn too, leaving no trailing assistant message in the Claude API request.